# Architecture decision record: shortening long tutoring sessions in a PHP app

**Context.** Our PHP tutoring app uses Claude Opus 5.5, a model with preserved thinking, and sends thinking blocks back each turn. Returned thinking must pass a prefix check against the conversation that produced it. Sessions grow long and need shortening.

**Options considered**

*A. Claude API compaction (beta, `compact-2026-09-04`).* The API writes the summary. This is the route that lets thinking in the turns we keep stay valid, provided compaction runs on a preserved-thinking model, kept turns follow unchanged, and `system` and `tools` are stable.

*B. Our summary plus recent turns.* Their thinking fails the check. We would strip `thinking` and `redacted_thinking` blocks from them, retaining everything else, or send `"drop_block"` on each request carrying them. Claude loses that thinking either way, and output tokens can increase.

*C. Our summary alone.* One user message combines our recap with the next instruction. No old thinking is included, so new thinking is valid.

**Decision.** Use A mid-lesson, where recent reasoning matters. Use C when a student starts a new topic.

**Consequences.** Production requests set `thinking.block_binding.prefix_mismatch_behavior` to `"drop_block"`, adding the `thinking-binding-controls-2026-08-01` header, so an unmet condition does not fail the request. We log `input_transformations`: each dropped block appears with `reason: "prefix_binding_mismatch"`, and a `path` inside a kept turn shows that a condition failed for that turn's thinking.

In the PHP SDK these fields are `blockBinding`, `prefixMismatchBehavior` and `inputTransformations`, the same spelling Java uses. If the service moves to Go or C#, they become `BlockBinding`, `PrefixMismatchBehavior` and `InputTransformations`.